A nurse practitioner new to a concierge clinic reads the AI-written patient overviews in the clinic's charting system and asks a colleague which model writes them. The clinic uses Elation Health, and the feature is Clinical Insights. Claude Haiku 4.5 exclusively powers it, according to Anthropic's customer story. Clinical Insights delivers summaries of a patient's health story directly within Elation's electronic health record (EHR). The summaries are cited, pointing back to the underlying notes, labs and problem list entries so that she can verify statements against the chart. They are also clinician-controlled: before a visit, she can click customizable buttons such as "Summarize last three visits." The feature first launched in September 2025 with another model provider, and Elation later migrated it to Claude.